**Tracking tools you didn't write**

Olumide's team uses web search in a Messages API app and shell commands in a Managed Agents session. Neither tool is code they wrote, and he wants to see each use on a timeline.

The OpenTelemetry span for this is `anthropic.tool_use <tool>`, where `<tool>` is the tool's name, as in `anthropic.tool_use bash`. One such span covers each use of a server tool on the Messages API, or of a tool from the Managed Agents agent toolset.

Who runs the tool matters for where the span comes from. The Claude API runs the agent toolset tools, except in a self-hosted sandbox, where the environment worker runs them. If Olumide moves his agent to a self-hosted sandbox, the API emits no tool span for those uses, and the worker in the Anthropic SDK emits it instead.